**We restricted SSH to one role back when we used the standalone Claude Science app. Now that the app has closed, do I have to assume that restriction is gone?**

No. A role-based SSH limit continues to apply to chats and Cowork tasks, provided the standalone app was turned on for your organization when it closed.

The gap to watch is old software. Claude desktop app versions older than 18.57950.2 apply neither the role limit nor the organization's **SSH** setting, so have anyone on an earlier version update. In HIPAA organizations, or for members behind a proxy that changes or removes standard browser headers, versions before 20.35637.0 stopped applying the limit when the app closed. Those members need 20.35637.0 or later once it's available.